Hannah documents her code carefully. At the veterinary-software firm where she works, every function has a comment block above it, and she assumed that her server would pick up those comments to explain each tool. She wants to confirm this before skipping the extra text.

It will not. In v1 of the MCP TypeScript SDK, according to the Node/TypeScript guide in Anthropic's mcp-builder skill, the `description` field must be explicitly provided when calling `registerTool`, because JSDoc comments (documentation comments written above code) are not automatically extracted. The explanation has to be written in the configuration object, the second argument to `server.registerTool`:

```typescript
{
  title: "Tool Display Name",
  description: "What the tool does",
  inputSchema: { param: z.string() },
  outputSchema: { result: z.string() }
}
```

Hannah should put each tool's explanation into its `description` string. The guide applies to projects already depending on v1 of `@modelcontextprotocol/sdk`.